Your code, not the sandbox, does the work when an agent on Claude Managed Agents (beta) calls a tool that your application implements, so your code must skip any call that was not allowed. These are custom tools, and unless you change their permission policy every call reaches you unchecked under `always_allow`. Server evaluation with `auto` is the usual recommendation. Approval with `always_ask` is the choice for irreversible effects, and for tools that should not fire merely because of end-user text you relayed.